Watching her notebook, Priya notices that a follow-up question printed "Thinking..." and an answer, but no line showing a web search. She wonders whether the search tool broke.

The same pattern appeared in the Claude Cookbook guide "The one-liner research agent" (September 12, 2025), whose Python module wraps the Claude Agent SDK in a function called `send_query()`:

```python
from research_agent.agent import send_query

result1 = await send_query("What is Anthropic? Only do one websearch and be concise")
result2 = await send_query(
    "What are some of their products?",
    continue_conversation=True,
)
```

For the first question, the activity log showed `Using: WebSearch()`, where WebSearch is the SDK's built-in web search tool. The second question reused the conversation through `continue_conversation=True`, and its log showed no new WebSearch call. That was one recorded run, so Priya shouldn't read it as a rule for all follow-ups, but a continued question without a search line matches the cookbook's own output.